**Testing a telemetry destination**

*Q: I've configured a telemetry destination for my organization. Is there a built-in call in the Anthropic TypeScript SDK to try it out, or do I need to write my own check?*

A: A dedicated beta method exists for this: `client.beta.organization.telemetryDestinations.test`. Hand it the ID of the destination you want to test.

```ts
const result = await client.beta.organization.telemetryDestinations.test(
  destinationID,
  { ...params },
);
```

The SDK makes a POST request to /v1/organizations/telemetry_destinations/{destination_id}/test. What comes back is a `BetaTelemetryDestinationTestResponse`, a separate type from the `BetaTelemetryDestination` that `retrieve` and `update` return, so type your variable accordingly.